**What should I put in a Claude Support ticket about a broken connector? I can't find any error ID.**

That depends on how the connector failed. If it's connected but one of its tools fails, there is no reference ID to find. Send Support the connector, the tool name, and the time the tool failed.

An authentication failure is different. In that case, include the newest `ofid_` reference from the error, the connector name, and the time and timezone. If you've retried several times, use the reference from the most recent error. Since you see no ID, check whether you're in the first situation, with a connected connector and a failing tool.